# The software on a fresh Claude Code cloud session

A Claude Code cloud session runs on a virtual machine (VM) that already holds common runtimes, build tools, and databases. Cloud sessions are available on Pro, Max, Ultra, and Team plans, and to Enterprise users whose seat includes Claude Code.

Python 3.x arrives with three package tools (pip, poetry, and uv), the code tools black, mypy, and ruff, and the pytest test runner. Data work is covered by packages such as pandas, SciPy, matplotlib, and scikit-learn.

For JavaScript there are two Node.js versions. Version 22 is the default, and version 24 is selected by placing `/opt/node24/bin` at the front of `PATH` within the same command that calls `node`. Alongside them sit npm, yarn, pnpm, bun, eslint, prettier, and chromedriver. Bun carries a caveat: it has known proxy compatibility issues when it fetches packages.

Six more language toolchains are present:

- Ruby 3.1, 3.2, and 3.3, with gem, bundler, and rbenv
- PHP 8.3, with Composer
- Java as OpenJDK 21, with Maven and Gradle
- Go, with module support
- Rust, with rustc and cargo
- C and C++, with GCC, Clang, cmake, ninja, and conan

Containers are handled by docker, dockerd, and docker compose. The two databases are PostgreSQL 16 and Redis 7.0, which are installed but not running until you ask Claude to start them. The browser is Chrome for Testing, located at `/usr/bin/google-chrome`, and the `CHROME_PATH` environment variable already points there. General utilities complete the set: git, gh, jq, yq, ripgrep, tmux, vim, and nano.